**Q: My understanding is that the LaTeX to PDF plugin for Claude only works on documents Claude writes from scratch, so my existing project is no use. Correct?**

No. According to the plugin's listing in the Claude marketplace, there are two starting points. Claude can write the LaTeX itself, or it can take your existing work from a link, either as a .tex file (a LaTeX document file) or as a zipped project. The listing then describes the remaining steps in order: Claude compiles the LaTeX, checks the first page and the warnings, and gives you the PDF. Note the scope of that check as the listing words it: "checks the first page and the warnings".